To look up a Google Cloud project's number, run:

```bash
gcloud projects describe PROJECT_ID --format='value(projectNumber)'
```

A company that wants to offer Enterprise Frontier Safeguards (EFS, beta) to its own customers on Google Cloud needs this number for every project that will call Claude with EFS. The numbers go to the Anthropic account team, along with the organization's name and the company's decision on using its own encryption key. This is the request for EFS platform approval. It follows project linking, and the company accepts the customer-use EFS terms once the team asks.